To find out which voice agents exist on a Bolna account, what a given agent's details are, which calls have taken place, what a particular call's details and transcript contain, which call batches there are, or what the account info and wallet balance show, Claude uses lookup operations. Those six operations make up the read tools of the bolna connector, Claude's marketplace link to the Bolna voice AI platform.